Marcus builds release tooling in Go. His team has packaged a reusable capability for Claude, and he wants the deploy script to register it with Anthropic's API and later look it up by ID to confirm that it exists.

This is the work of the beta Skills methods in the Anthropic Go SDK, under `client.Beta.Skills`. `New` creates a skill by sending POST /v1/skills with an `anthropic.BetaSkillNewParams` value. `Get` retrieves one by sending GET /v1/skills/{skill_id}; it takes the skill ID string and an `anthropic.BetaSkillGetParams` value.

```go
// newParams is an anthropic.BetaSkillNewParams
created, err := client.Beta.Skills.New(ctx, newParams)

// getParams is an anthropic.BetaSkillGetParams
fetched, err := client.Beta.Skills.Get(ctx, skillID, getParams)
```

Both `created` and `fetched` are `*anthropic.BetaSkill`, so one helper function in Marcus's script can accept either result. The creation method is named `New`, and it needs no ID argument.